Curricula mapped to standards in all 50 states are available to verified US K-12 educators through a link that Anthropic provides, and Anthropic describes these curricula as evidence-based. The same educators also get a library of teaching skills along with premium Claude capabilities. All three come as parts of Claude for Teachers, which costs nothing for a K-12 educator in the US who has been verified.